# Two ways an MCP server reaches Claude

An MCP server can become a connector in Claude by one of two routes. A directory connector is a server that Anthropic has reviewed and listed in its directory. A custom connector is a server that a user, or an organization Owner, adds to Claude by entering its URL, and Anthropic does not review it. The routes are not exclusive: a developer may list a server in the directory, hand it out as a custom connector, or do both.

Underneath, the two kinds are alike. They share the same MCP infrastructure, the same transport and the same authentication. The runtime carries one caveat: when a server is used as a custom connector, the developer should plan for the views of its MCP App to lose some device features. The remaining differences lie around the runtime, in review, discoverability, distribution and some features such as file transfers.

Discoverability is the difference users see first. Inside Claude, a directory connector can be found by browsing, by searching and through Suggested Connectors, and it appears as a named card with a logo. A custom connector has no in-product discovery at all and is labeled as custom. Publishing the server somewhere else does not change this, because only a listing in Anthropic's directory makes a connector discoverable in Claude. An entry in the open MCP Registry has no such effect.

One authentication-related option also depends on the route. Anthropic-held client credentials are available to directory connectors and are not available to custom connectors, even though both kinds otherwise authenticate on the same infrastructure.